`far-end-camera-capability-change` belongs to the far end camera control events of the Zoom Video SDK for Web, and it fires when camera capabilities change. The payload has two fields: `userId`, which is a number, and `ptz`, which is of type `PTZCameraCapability`. The events reference in the partner-built Zoom plugin for Claude writes the listener like this:

```typescript
client.on('far-end-camera-capability-change', (payload: {
  userId: number;
  ptz: PTZCameraCapability;
}) => {});
```